**Q: I figured a session-level `model` override in Claude Managed Agents merges with the agent's model settings, like a partial patch. Right?**

It is a full replacement. In Claude Managed Agents (beta, header `managed-agents-2026-04-01`), a session can override `model` without altering the stored agent, but the override takes the place of the agent's entire `model` object. The agent's own `effort` does not come along. Suppose the agent was defined with `"effort": "high"` and the override names only a model ID: that session doesn't inherit the setting from the agent. To run it at a level you choose, write `effort` into the override's `model` object:

```json
{"id": "claude-opus-5-6", "effort": "high"}
```

The stored agent keeps its configuration either way. Some behavior described here differs on Amazon Bedrock.